Ahead of any `USER` instruction, a Dockerfile for self-hosted Claude Managed Agents workers has to empty the shell's history characters, switch off completion, disable the history file, and locate the terminal description. On Alpine with `bash` installed, these lines do it:

```dockerfile
ENV histchars=
RUN printf '\nset disable-completion on\n' >> /etc/inputrc
ENV INPUTRC=/etc/inputrc TERMINFO=/etc/terminfo HISTFILE=/dev/null
RUN test -r /etc/terminfo/d/dumb
```

Other bases keep `d/dumb` elsewhere, so both occurrences of `/etc/terminfo` must become that base's directory. A missing file makes the build fail at the final `RUN test` line.